**I ported code that sets `temperature` to 1.5, and we're pinned to Claude API version `2023-06-01`. What range is legal?**

On version `2023-06-01`, `temperature` must be between 0.0 and 1.0, so 1.5 returns a 400 validation error (`invalid_request_error`). An in-range value isn't always enough, though. Claude Opus 5.6, Claude Sonnet 5.6, Claude Opus 5.5, Claude Opus 5, Fable 5/5.1/5.2, Opus 4.8 and Opus 4.7 have removed `temperature` and return 400 when it's sent, except that Claude Sonnet 5.6 can accept a default value before API version `2026-10-21`. For those models, delete the parameter. On version `2026-10-21`, any `temperature` is a 400 for every model.